Months after a bakery franchise added Claude to its store managers' Slack channel, a developer reruns the original install script with a bad value. He worries that the failure wiped the working configuration, and the error code isn't one that his setup handler knows.

In the Claude Tag API (beta, Claude Enterprise organizations only), a setup request for a channel that's already set up works like an update and returns an update's errors. For example, an unknown environment is reported as `environment_not_found`, a settings error, whereas a first-time setup uses `slack_channel_set_up_environment_not_found`.

The configuration is safe: after a refusal, the channel keeps what it stored. The one caveat is the reply mode exception, which applies after a `409`. A script that can run twice on a channel should handle both update errors and channel setup errors.